An IT administrator, Devon, wants every employee's session in the company's in-house cloud agent to include the organization's standard report-writing instructions. Employees also ask why the personal instructions on their laptops never show up there.

Both kinds are Agent Skills, directories containing a `SKILL.md` file. User-level skills apply across all of one person's projects, and organization-level skills are deployed by an admin. Neither exists inside a sandboxed or cloud-hosted agent's environment, because an agent in a container or on a remote server can't reach the user's local filesystem.

The team that builds the agent must provision these skills from an external source. Examples include cloning a configuration repository, accepting skill URLs or packages through the agent's settings, and letting users upload skill directories through a web UI. Devon asks for a cloned configuration repository for the organization's skills and a web upload for personal ones.